**Name only, or the whole definition?**

Giving Claude a tool mid-conversation takes just a name if the tool was declared earlier:

```json
{ "type": "tool_reference", "name": "search_tickets" }
```

An undeclared tool needs its name, description and input schema spelled out:

```json
{
  "type": "tool_definition",
  "definition": {
    "name": "get_weather",
    "description": "Get the current weather in a city.",
    "input_schema": {
      "type": "object",
      "properties": { "city": { "type": "string" } },
      "required": ["city"]
    }
  }
}
```

Mixing the two in a single system message is allowed on the Claude API with the `inline-tools-2026-09-15` beta header. Either object is the value of the `tool` field in a `tool_addition` block.